`stream.attachVideo` returns the element that displays a user's video in the Next.js Zoom Video SDK example of the Zoom plugin, a partner-built Claude plugin in Anthropic's knowledge-work-plugins repository. For the local user, the code first awaits `stream.startVideo()`, looks up the user with `client.getCurrentUserInfo()`, attaches at `VideoQuality.Video_360P`, and appends the element to a container div held in `containerRef`.

```tsx
await stream.startVideo();
const currentUser = client.getCurrentUserInfo();
const element = await stream.attachVideo(
  currentUser.userId,
  VideoQuality.Video_360P
);
containerRef.current?.appendChild(element);
```